**Q: Four of us added Claude to a group message in Slack. Who pays for that, the person who asked or the company?**

The company. When members add Claude Tag to a Slack group DM, meaning a direct message among several people, Claude acts with its own service accounts and the work bills to your organization's usage balance. This differs from a one-to-one DM from a member who has connected a Claude account, which runs on that member's own account.

Two limits keep group DM spending in check. The organization-wide spend limit caps group DM work along with channel work. The **Default spend limit**, the amount that also applies to each channel without a limit of its own, applies to each group DM.